Before a Monday launch, Gareth, a Cloud Application Administrator at a consulting firm, is writing the staff announcement. He needs to know what he will be asked to approve for the Claude add-in in Outlook and how long people must wait afterward.

Claude for Outlook reads mail and calendar data through Microsoft Graph, which needs a one-time consent for the whole tenant. The Microsoft permissions screen that Gareth sees when he opens the admin consent link lists four permissions: `Mail.ReadWrite`, `Calendars.Read`, `User.Read`, and `offline_access`.

Once he selects Accept, all users in the organization can use the add-in without additional Microsoft prompts. There is no wait for the grant, which takes effect immediately. The only delay belongs to the add-in rollout itself, which can take up to 72 hours, so that is the figure for his announcement.